A social worker covering a rural area finishes a family meeting, sits down in her car, and thinks about the long drive followed by hours of typing. Binti, the child welfare platform, has a Claude-powered feature for this moment, called Binti Form and Case Note Completion.

She has two ways to supply material: record the family meeting, or upload handwritten notes. Either way, she receives AI-drafted documentation that is ready for her review. Recordings can be uploaded immediately after a home visit, even from the car, so the drafts are already prepared by the time she returns to the office. The output is a draft for her to check. Anthropic's case study on Binti says this way of working reduces report writing time from 3-4 hours to under 2 hours.